A traveler types "a long weekend somewhere warm, leaving Friday" into a Claude-based product and sees only hotels or flights from the developer's inventory. The request was freely worded, but the output is limited to that inventory. Claude Platform classifies offerings as promptable or non-promptable by what end customers can do, and limited output makes this one non-promptable. The example is known as travel search.